**The `image` content block**

An `image` content block carries a picture to Claude inside the `content` list of a user message. Its `source` object has three fields: `type` set to `"base64"`, a `media_type`, and `data` holding the base64-encoded file as a string. In the Claude Cookbook's vision best-practices notebook (May 8, 2024), which uses the Anthropic Python SDK, .jpg files are labeled `image/jpeg` and .png files `image/png`.

```python
import base64

with open("../images/best_practices/nine_dogs.jpg", "rb") as f:
    data = base64.b64encode(f.read()).decode("utf-8")

image_block = {
    "type": "image",
    "source": {"type": "base64", "media_type": "image/jpeg", "data": data},
}
```